# Code review: a release-notes command and a nested skill in Claude Code

A pull request adds a custom command and a skill to a repository whose team uses Claude Code. The command body reads:

```text
Write release notes for package $ARGUMENTS.0 at version $ARGUMENTS.1.
```

**Comment 1: argument syntax.** The dotted form is the older indexed syntax. Claude Code 2.1.19 (January 23, 2026) changed it from `$ARGUMENTS.0` to bracket syntax, `$ARGUMENTS[0]`. That release also added the shorthand `$0`, `$1` and so on for reaching individual arguments in custom commands. Either rewrite follows the 2.1.19 syntax:

```text
Write release notes for package $ARGUMENTS[0] at version $ARGUMENTS[1].
```

```text
Write release notes for package $0 at version $1.
```

**Comment 2: session ID.** The skill asks the user to paste a session identifier by hand. Version 2.1.9 (January 16, 2026) added the string substitution `${CLAUDE_SESSION_ID}`, which gives a skill the ID of the current session, so the skill text can say:

```text
End the draft with the line "Session: ${CLAUDE_SESSION_ID}".
```

**Comment 3: location.** The author placed the skill in `packages/web/.claude/skills` and asked whether it must move to the repository root. Version 2.1.6 (January 13, 2026) added automatic discovery of skills from nested `.claude/skills` directories when Claude Code works with files in subdirectories, so the skill can stay beside its package.

**Comment 4: approval.** This skill declares no additional permissions and no hooks. Version 2.1.19 changed skills of that kind to be allowed without requiring approval. A later commit that gives the skill hooks or extra permissions would take it outside the group that the change covered.